**Quick way to toggle MCP servers in Claude Code?**

Claude Code 2.0.60 enabled two forms of the `/mcp` slash command for this, described in its changelog as a way "to quickly toggle all servers":

```
/mcp enable [server-name]
/mcp disable [server-name]
```

The first switches MCP servers on, and the second switches them off. Version 2.0.60 also changed how Fetch treats web content: it was updated to skip summarization for websites that are pre-approved, and the change was stated only for those pre-approved sites.